An investment club treasurer has been averaging his holdings' returns equally, even though one position is far larger than the other, and he has nothing to measure the result against. The Analyze phase of a portfolio performance review with Claude addresses both gaps. Once Claude has retrieved returns for each holding through an enabled data integration such as FactSet (which may require a separate subscription or API key), he asks for portfolio-level analysis:

```
Calculate the weighted average portfolio return based on position sizes for each time period. Compare each holding's total return against the NASDAQ-100 index returns.
```

The weighted average counts each holding according to its position size, across the 1-month, 3-month, YTD (year-to-date) and 1-year periods retrieved earlier. The NASDAQ-100 is the benchmark in this example of a concentrated technology portfolio.